**Q: Our trial uses multi-dose vials. My understanding is that the NIH-FDA clinical trial protocol template wants more from us than the general storage conditions. Correct?**

Correct. Section 6.2.3, "Product Storage and Stability," asks every protocol to describe the storage and stability requirements for the study intervention and the control product, with protection from light, temperature and humidity given as examples. For studies that use multi-dose vials, it adds a second request: information on stability and expiration time after initial use, for example once the seal is broken. This template for Phase 2 and 3 trials ships as an asset of the clinical-trial-protocol skill in Anthropic's anthropics/healthcare GitHub repository.